The Default option in Claude Code's `/model` picker can resolve, on an Enterprise plan, to the model recorded on your claude.ai account. Claude Code v2.1.280 or later makes that record when you save a default with `/model` while logged in with the account. This resolution applies when your admin hasn't set an organization default model, and the Default row then shows the recorded model's name. If model restrictions exclude that model or it isn't available to your account, Default resolves as if nothing were recorded.